**Tracing and mocking tools that patch the old HTTP library**

Sentry and OpenTelemetry instrumentation, and mocking through `vcrpy`, `respx` or `pytest-httpx`, can work by patching `httpx`. The `anthropic` Python SDK 1.x sends Claude API requests through `httpx2` instead, so those tools need to be covered during the upgrade from 0.x. A single call handles them, and it is also the alternative to editing each `httpx` import. Put `httpx2.alias_httpx()` at the very top of the application's entry point.

```python
import httpx2
httpx2.alias_httpx()

# remaining application imports follow
```